`is_error` lets a `user.custom_tool_result` event close a custom tool call that failed. In Claude Managed Agents (beta), a call stays open until it has a result, so a Python client catches the exception from its own code (`run_deploy` here) and turns it into text:

```python
try:
    text, is_error = run_deploy(tool_input), False
except Exception as error:
    text, is_error = f"Deploy failed: {error}", True
```

If the input lacks a branch and `run_deploy` raises `ValueError("branch is required")`, the client sends the text `Deploy failed: branch is required` with `is_error` true.